**Q: Why does each claim in Clinical Trial Forecast have a `public_claim` and a `public_context` on top of the verbatim text? It looks like duplication to me.**

The extra fields exist because the claim checkers in Anthropic's Clinical Trial Forecast skill work from public sources and never see the forecast report. The claim-extraction prompt therefore requires Claude to write `public_claim` and `public_context` for every claim. They hold the same checkable assertions, restated so that they stand alone and nothing confidential leaves the project. The restatement does not disguise public information: the trial, the drug and every public fact keep their names and numbers exactly.